A cost-effective boost in intelligence is one of the outcomes that Anthropic promised to cover through live demos in its Code with Claude session "Getting more out of Claude Platform." Boosting intelligence is among that session's three stated goals, alongside cutting cost and managing context. The approach that Anthropic names for getting this cost-effective boost is the advisor strategy.